`~~project tracker` is a connector category placeholder in the design plugin of Anthropic's knowledge-work-plugins repository, standing for whatever project tracking tool the user connects. The plugin includes three MCP servers (tool connectors) for it: Linear, Asana and Atlassian (Jira/Confluence). Its CONNECTORS.md lists Shortcut and ClickUp as other options. No other category in the plugin's connector table has more than one included server.